A team lead is about to show benchmark notes for a meeting-summary skill to her department, and someone is bound to ask how those notes were produced. She wants to describe the procedure in order.

The skill-creator plugin's analyzer agent follows six steps when it analyzes benchmark results:

1. Read the benchmark data.
2. Analyze per-assertion patterns.
3. Analyze cross-eval patterns.
4. Analyze metrics patterns.
5. Generate notes.
6. Write notes.

The first step sets the ground for the rest. The analyzer reads benchmark.json, which contains all run results, and notes the configurations tested, `with_skill` and `without_skill`. It also takes in the `run_summary` aggregates, which have already been calculated before the analyzer begins. The last step saves the notes to `output_path` as a JSON array of strings.